**Q: Our proxy normalizes API responses, stripping fields it doesn't recognize and rewriting tool-use IDs. Is that a problem for Claude Code?**

Yes. Where the upstream accepts the format that the gateway receives, Claude Code expects an LLM gateway to pass requests and responses through unchanged. Responses and streaming events should come back with no dropped fields and no rewritten tool-use IDs.

One field matters specifically for auto mode, where a classifier checks actions such as shell commands before they run. The gateway has to keep `safeguard_results` so that the results of the server-side checks get through. When the server's checks aren't reaching a session, users can see a notice saying "this session isn't eligible."